**Claude just asked to call my tool, so surely it remembers that when I send the next request? I was planning to save only the text part of its reply.**

It does not remember. Claude doesn't store conversation history between Claude API calls, so managing that history is your job, and this stays true when tools are involved.

Saving only the text would also drop something important. When Claude decides to use a tool, its assistant message typically holds a text block, which explains what it is doing, and a tool use block, which names the tool to call and its parameters. You must preserve the entire content structure of that message, including all of its blocks, in the history you maintain. Later requests depend on that full record for Claude to have the context of the conversation.